An IT helpdesk agent on Claude Haiku 4.5 runs diagnostics through tools with thinking enabled. Its usage logs show a pattern: `cache_creation_input_tokens`, the count of tokens written to the prompt cache, jumps whenever an employee types a reply after a round of tool calls.

This is model-specific behavior on the Claude API. On Opus models before 4.5, Sonnet models before 4.6, and Haiku models through Haiku 4.5, a regular (non-tool-result) user message with thinking enabled strips previously cached thinking blocks from context. Every message after the first stripped block falls out of cache, which produces the spike on turns where plain user text follows tool use.

Later models handle the request differently. Claude Haiku 5.5, Sonnet 4.6 and later, and Opus 4.5 and later preserve previous-turn thinking blocks by default, so moving the agent to one of them removes this cause.